Sonnet 4.6 joined the Claude model family on February 17, 2026, when Anthropic introduced it as its latest balanced model, combining speed and intelligence for everyday tasks. Claude Sonnet 4.6 delivered improved agentic search performance while consuming fewer tokens. Two capabilities were supported at launch: extended thinking and a 1M token context window. That context window was still in beta on launch day, and it left beta for Claude Sonnet 4.6 on March 13, 2026.